Running a small pottery studio means collecting different things from different people. In one month the owner needs sign-ups for a class, replies to an open-house invitation, orders for glazed mugs and comments from students who finished a course. She wonders whether one tool inside Claude can handle such different paperwork.

The Jotform connector for Claude builds all four kinds: registration forms, RSVP forms, order forms and feedback forms. Its marketplace listing names a longer range, which also includes surveys, research questionnaires, application and intake forms, request forms, lead generation forms, assessments, evaluation forms, quizzes and appointment booking forms, and it ends with "and more." For each one she describes what she wants to collect, and Jotform generates a complete form. Private lessons could get an appointment booking form the same way, and a teaching vacancy an application form.